**Testing prompts where the obvious move is wrong**

Any prompt can get an agent to produce a reply, so a reply alone says little about prompt quality. The harder job is a correct result in a situation where the first, obvious action would be a mistake. For that reason, several (not necessarily all) of the breakout exercises in `anthropics/agent-sdk-workshop`, which teaches the Python Claude Agent SDK, contain a case designed to be tricky so that careful prompting pays off. The workshop calls these its edge-case scenarios.